An operations manager at a staffing agency is asked by the sales team to look over a new outreach plugin before they add it to Claude. His question is simple: what comes in the package, and where does it connect?

For the Meerko plugin on the Claude marketplace, the answer has two parts. First, it includes a connector named Meerko, which connects to api.meerko.ai. Second, it includes five components, and each of them uses the Meerko MCP server: find-leads, first-customers, pipeline, triage-replies and write-sequence. In order, these build a lead list with verified emails, find 10 companies that could buy from the user, show who is interested, booked and won, sort new replies and draft answers, and draft a 3-step email sequence. Meerko's listing describes the whole as "the open-source outbound engine".